**Do my users need to type something like "search the web" before Claude will use its search tool? I was going to add keyword detection to my backend.**

Keyword detection isn't needed. Once the schema for Claude's built-in web search tool is in the tools list of your request, Claude automatically decides when to search, based on the question itself. The Claude Academy course "Claude with Google Cloud's Vertex AI" gives the example "What's the best exercise for gaining leg muscle?" That question never mentions searching, yet it might trigger a search for current fitness research. Note the word "might": including the schema makes the tool available, and the decision about when to use it belongs to Claude.